Agent view is a screen in Claude Code for tracking several local sessions side by side. It helps you follow those sessions, but you still start each one and give it its task yourself. That is the difference from a Claude Code project (public beta on Pro, Max, Ultra, Team, and Enterprise plans), where Claude starts and tracks the sessions instead of you.